**Permanently removing the event data of one Claude Code cloud session**

A user who wants the event data from a particular Claude Code cloud session gone does not need to wait for a specific moment, because removal is possible whenever they choose. The result is permanent, so it is worth confirming that the right session has been selected. The way to get this result is to delete that individual cloud session.